Volunteers at an astronomy club run a Claude agent over their telescope-control code and a few observation logs. A status page should print everything the agent has been given, but the first draft assumed that every item was a file.

A Claude Managed Agents session (one run of an agent) can have both files and GitHub repositories attached as resources. The Anthropic Java SDK therefore returns `client.beta().sessions().resources().list(session.id()).data()` as a discriminated union, meaning that each entry is one of several variants. Test the variant with `isFile()` or `isGitHubRepository()`, narrow it with `asFile()` or `asGitHubRepository()`, and then read `id()` and `_type()`.

```java
var listed = client.beta().sessions().resources().list(session.id());
for (var entry : listed.data()) {
    if (entry.isFile()) {
        var fileResource = entry.asFile();
        System.out.println(fileResource.id() + " " + fileResource._type());
    } else if (entry.isGitHubRepository()) {
        var repoResource = entry.asGitHubRepository();
        System.out.println(repoResource.id() + " " + repoResource._type());
    }
}
```